The tech-debt skill is one of the skills in the Engineering plugin, which Anthropic publishes in the GitHub repository anthropics/knowledge-work-plugins. Its definition lives in the file `engineering/skills/tech-debt/SKILL.md` under the heading "Tech Debt Management". The skill's stated job is to systematically identify, categorize and prioritize technical debt. The plugin that contains it is primarily designed for Cowork, Anthropic's agentic desktop application, and it also works in Claude Code.